**Where do I find token counts for each step of an Agent SDK query?**

*I just started with the Claude Agent SDK in TypeScript. I can see the final cost, but I want numbers for each request Claude makes along the way. Where are they?*

Look at the assistant messages. A step is one request/response cycle inside a `query()` call, and each assistant message wraps a nested `BetaMessage` that you reach through `message.message`. It has an `id` and a `usage` object with token counts:

```typescript
if (message.type === "assistant") {
  console.log(message.message.id, message.message.usage.input_tokens);
}
```

In the Python Agent SDK the same data sits directly on the message, as `AssistantMessage.message_id` and `AssistantMessage.usage`. Two cautions apply in both languages: parallel tool use repeats an ID across several messages, so count each ID once, and per-step `output_tokens` is only a placeholder.